Looking to trim the monthly bill, the owner of a crossword-hint app reads that Claude's API can hold a conversation on the server. She plans to adopt that, delete the app's caching markers, and forecast lower costs, since requests will be so much smaller.

The forecast is mistaken. Message threads, a beta Messages API feature enabled with the `thread` field and the header `message-threads-2026-08-12`, let later requests send only new messages, but they do not change pricing or rate limits. They also cache nothing on the developer's behalf. Prompt cache breakpoints, the `cache_control` markers that decide what gets cached, are still the developer's choice, as they are without a thread, though some caching limits differ inside one.

The hint app should keep its caching in place. What a thread can give it is smaller requests and a lower, steadier time to first token in long conversations.